A travel planning assistant tidies its conversation history before every request. It merges neighboring text pieces, trims whitespace and drops block types it doesn't recognize. One day a model refuses halfway through an itinerary, another model finishes it, and an unfamiliar block appears in the history.

The unfamiliar item is a `fallback` block, which marks where the other model took over. For requests that enable Resumable Messages, a Claude API beta with the header `resumption-2026-10-08`, later requests must carry every complete content block exactly as it was received. Merging, trimming or dropping blocks breaks that rule, whether the takeover came from a retry with the resumption token or from server-side fallback.

The assistant should store the complete blocks untouched and send them in `messages`. Cosmetic cleanup, such as hiding text that the second model started again, belongs in the display only.